**Q: The first step of marketing-monday doesn't stop to ask my permission before pulling data. Is that intended?**

Yes, that is by design. Step 1 of the marketing-monday skill in Anthropic's Small Business plugin has no approval gate, because "Reading data is not an approval-worthy action." You invoked the command, so it runs. The step triggers the `growth-pulse` skill and pulls every connector in one parallel batch instead of one after another. It takes whatever is connected, or exports, and produces five views: channel trend, funnel conversion, campaign return, product performance, and sentiment. Each view carries a status, and anything missing is marked "n/a" rather than silently dropped.